Priya, a platform engineer, has inherited a Terraform configuration and needs it to read details about a workspace that already exists in her company's Anthropic organization. She wants to know the minimum she has to supply.

The Anthropic Terraform provider, a public beta installed from `anthropics/anthropic`, has a data source for this called `anthropic_workspace`. It takes one required argument, `workspace_id`, a string holding the ID of the Workspace:

```hcl
data "anthropic_workspace" "existing" {
  workspace_id = var.workspace_id
}
```

Nothing else goes in the block. Every other attribute of the data source, such as `name`, `tags` and `created_at`, is read-only, so Priya reads those values from the result and does not set them. Once she has the Workspace ID in `var.workspace_id`, the lookup is complete.